**Q: I figured thread events would mirror session events in the Bedrock part of the Go SDK, so I went looking for `Threads.Events.Send`. Where is it?**

It isn't there. In the Anthropic Go SDK, the beta resource `client.Beta.Bedrock.Sessions.Threads.Events` has only `List` and `StreamEvents`. A `Send` method exists one level up, at `client.Beta.Bedrock.Sessions.Events.Send`, which takes a session ID.

To read a thread's events, call `List` with the thread ID. It sends GET /v1/sessions/{session_id}/threads/{thread_id}/events and returns `*pagination.PageCursor[anthropic.BetaManagedAgentsBedrockSessionEventUnion]` plus an `error`. That item type is the same one that the session-level event list returns.

```go
// params is an anthropic.BetaBedrockSessionThreadEventListParams
page, err := client.Beta.Bedrock.Sessions.Threads.Events.List(ctx, threadID, params)
if err != nil {
	return err
}
```